**Where the PagerDuty API key is applied**

An admin connecting PagerDuty to Claude Tag may ask at what point the API key is attached when Claude reads incidents or on-call schedules through PagerDuty's HTTP API. The injection happens at the network boundary rather than inside the sandbox. The part of Claude Tag's PagerDuty connector setup that is responsible for adding the credential there is called the Agent Proxy.